Claude Opus 5.5 and Claude Sonnet 5.5 share one platform rule for computer use, the client-side tool for operating a desktop. On the Claude API and on Google Cloud, each accepts only the computer toolset, `computer_toolset_20260801`, and answers the earlier `computer_20251124` tool with a 400. On Amazon Bedrock the earlier tool is still accepted for both models. The declaration that the Claude API and Google Cloud require is:

```python
tools=[{"type": "computer_toolset_20260801"}]
```